**Create call succeeded, but `content_scan.assessment` is null. Did the scan fail?**

Not if `status` reads `processing`. When content scanning is on, `POST /v1/organizations/plugins` in the Plugins API (Claude Enterprise organizations only) responds while the scan is still running, and the verdict arrives asynchronously:

```json
"content_scan": { "status": "processing", "assessment": null, "reason": null }
```

The `assessment` is set once `status` is `completed`, so a pipeline cannot take a verdict from this response. It can read the plugin later with `GET /v1/organizations/plugins/{plugin_id}`.

The descriptive fields in the create response have a different origin. The plugin's `name`, `display_name`, `description`, and `manifest_version` come from the uploaded files, not from fields in the request.